**The two meanings of `404` in the Plugins API**

`404` from the Plugins API can mean that the requested resource was not found. It can also mean that the API is not enabled for the organization, in which case the endpoints read as nonexistent. Organization type is reported differently: a caller whose organization is not Claude Enterprise receives `400` with the message `this endpoint is not supported for this organization type`.